**Q: What gets written to the cost log after judge setup in the Claude Code Migration Kit, and in what format?**

The 00b judge-setup prompt has Claude append one timestamped line for the step to `migration/cost-log.tsv`. If the file is absent, Claude creates it with this header, where `\t` is a tab:

```
step\ttimestamp\twall_clock_min\ttokens\tsubagents\tmodel
```

Rows are plain tab-separated values with no `key=` prefixes. Claude uses real values where they are available and `unknown` where they are not. The prompt's example of a valid row is:

```
3	2026-06-11T14:02Z	21	2035336	35	claude-sonnet-4-6
```

The step number and values vary from run to run, but the format stays the same.